**Best practices in the Zoom plugin's scopes-architecture guide**

The OAuth scopes-architecture guide of the partner-built Zoom plugin, found in Anthropic's knowledge-work-plugins GitHub repository, lists three best practices for Zoom scopes, the permission strings that limit API access. The first is to request the minimum scopes needed. The second is to use granular scopes, Zoom's newer and more specific format, for specific operations. The third is to document required scopes in code, which the guide illustrates with a comment above a function.